Priya maintains a booking system for a chain of climbing gyms. Her habit with Claude Code is to type "add waitlists to classes" and watch the edits arrive. Two hours later she is still steering it back, because the first version missed how cancellations already work.

Claude Code has a recommended workflow for this problem: Explore, Plan, Code, and Commit. Most people who skip it jump straight to asking Claude to write code, which means more course-correcting later on.

Priya should change the order of her work. She first has Claude explore the project for context and produce a plan of action, both of which plan mode handles (Shift + Tab until the status bar shows "plan mode on"). Coding starts once she approves the plan, and she finishes by reviewing and pushing the result.